**Q: I opened the road trip planner in anthropics/claude-quickstarts expecting a database and a chat library. How is the front end put together?**

The road trip planner (`managed-agents/roadtrip-planner`) needs neither, because it treats a Claude Managed Agents session as a chat backend that can already be resumed. Its client comes down to three pieces, all living in `src/lib/use-managed-agent-session.ts` and `src/lib/transcript.ts`. The first is a single EventSource connected to `/api/stream`, which relays the session's server-sent event (SSE) tail. The second is the SDK's `accumulateManagedAgentsEvent`, run in the browser to assemble streaming previews into a growing message. The third is one fold, a function that turns the array of session events into turns the page can render.